Two saved credentials let Claude open pull requests through the self-hosted Agent Proxy for Claude Code (public beta) on runners without Anthropic-managed git. Add them, using a GitHub token without admin rights, to a bundle that applies to those runners' sessions:

* **Bearer** for `api.github.com`, for REST API calls, which Claude can make with `curl`.
* **Basic** for `github.com`, for branch pushes, with `x-access-token` as the username and the token as the password.

If you restrict the credentials' methods, keep `GET` and `POST` allowed.